On Friday, a backend developer named Tunde opened a pull request for a billing fix, and Claude went over the code with him that afternoon. By Monday, two checks are failing and a colleague has left comments. He doesn't need a second review. He wants something to keep an eye on the pull request and deal with what comes in.

The Claude Code command for this is `/steward`. It skips the review that `/ship` performs and goes straight to a watch, which is Claude's ongoing work on a pull request: failing checks, merge conflicts, and reviewers' comments. Tunde checks out the branch of the pull request in his local clone, opens Claude Code there, and types:

```text
/steward
```

The pull request has to be his own and still open. Because Claude works with his sign-ins during a watch, he decides where it's safe to run one before leaving it alone.